A data analyst named Tomás wants Claude Code to query his team's reporting service through an MCP server, an add-on that supplies extra tools. The server, which he named `reports`, shows `Failed to connect`, and he is about to start probing the network by hand.

He can read the failure detail first. For this status, Claude Code prints the HTTP status or error code plus whatever error text the server sent back, in the output of either command:

```bash
claude mcp list
claude mcp get reports
```

That text frequently states the cause outright, for example a header that is missing or a token that was refused.

The detail depends on the version. Before v2.1.219, Claude Code displayed only the bare `Failed to connect` status, so on those versions Tomás would test an HTTP server's URL with `curl -I` or run a stdio server's command himself.